**Reusing one body file with a per-run override**

One YAML or JSON file can serve several Claude API requests if a single value changes each time. The `ant` CLI allows this because it merges the stdin body with flags and lets a flag override a matching top-level scalar. Arrays call for care. A flag such as `--message` or `--tool` also takes priority, and it discards every element that the body held for that field instead of extending the list.

```sh
ant beta:agents create --name "Agent B" < base.yaml
```